# How to switch Claude Code from a Console login to Claude Enterprise

These steps are for a developer whose Claude Code is authenticated against a Claude Console organization and whose company has provisioned a Claude Enterprise account.

**1. Clear out old credentials before logging in.** Search shell profiles, dotfiles and CI configs for the environment variables `ANTHROPIC_API_KEY` and `ANTHROPIC_AUTH_TOKEN`, and remove any `apiKeyHelper` setting. A leftover Console credential silently outranks the new login. In that state `/login` looks successful while usage is still billed to the old Console organization. Credentials that a CI pipeline depends on are an exception: leave them until the pipeline has a replacement or a retained Console org.

**2. Look for other overrides.** The following also override or bypass `/login`:

- `CLAUDE_CODE_OAUTH_TOKEN`
- `ANTHROPIC_BASE_URL`
- the `CLAUDE_CODE_USE_BEDROCK`, `CLAUDE_CODE_USE_VERTEX` and `CLAUDE_CODE_USE_FOUNDRY` flags

**3. Open Claude Code's own settings files.** Credentials can sit in the `env` block of `~/.claude/settings.json` and of the `.claude/settings*.json` files inside repositories.

**4. Log in.** Start Claude Code from the terminal, then switch the authentication method inside the session:

```
claude
/login
```

Pick "Claude account with subscription" as the login method. When asked for an organization, choose the Claude Enterprise organization rather than the Console org or a personal account, and authorize.

**5. Verify.** Back in the terminal, run:

```
/status
```

Confirm that Claude Code shows your Enterprise organization.